Adding members to a Zoom Phone monitoring group is a POST to `/phone/monitoring_groups/{monitoringGroupId}/monitor_members`, an operation with the ID `addMembers`. The same path answers the question of who is in the group when called with GET, which is `listMembers`. Clearing out all monitors or monitored members from the group happens when the path is called with DELETE, and the Zoom Phone API names that bulk operation `removeMembers`.